Code with Claude San Francisco, Anthropic's event on May 6, 2026, gave stage time to speakers from other companies. Mario Rodriguez of GitHub presented "Caching, harnesses, and advisors: Building on Claude at GitHub scale" together with Brad Abrams of Anthropic. Arnab Bose of Asana presented "Building with Claude Managed Agents and Asana AI teammates." Recordings of both talks appear on the event page.